**Q: Bad `Origin` header hits my MCP HTTP server. Ignore it, or reject?**

Reject it. In the Model Context Protocol (MCP) Streamable HTTP transport, revision 2026-07-28, servers MUST validate the `Origin` header on all incoming connections. The purpose is to prevent DNS rebinding attacks, through which a remote website could interact with a local MCP server.

When the `Origin` header is present and invalid, the server MUST respond with HTTP 403 Forbidden. A body on that response is optional: it MAY be a JSON-RPC error response that has no `id`. Note the wording of the condition: the 403 rule is stated for a header that is both present and invalid.